A technical trainer copied a sample project to a workshop laptop as a plain folder with no version history. He wants a way to discard an experimental code change if it turns out badly.

The support-desk runbook in the GitHub repository anthropics/single-agent-loop-kit handles this during setup. The exercise has Claude Code fold one subagent of the example support agent, which is step 3 of the kit's single-agent-loop skill, on a new git branch. So that the fold can happen on a branch he can throw away, the runbook has him make the example folder, `single-agent-loop-kit/examples/support-desk`, a git repository first:

```bash
git init && git add -A && git commit -m "Starting point"
```

A colleague whose copy of the kit is already a git checkout skips this step.